**Q: Is it `claude plugin` or `claude plugins`? I've seen both in people's notes and I'm not sure which one is the typo.**

Neither is a typo. `claude plugin` is the Claude Code command for managing plugins, and `claude plugins` is an alias for it, so both spellings reach the same command. The actual work happens through subcommands placed after it. Installing the code-review plugin, for instance, uses the `install` subcommand:

```bash
claude plugin install code-review@claude-plugins-official
```

Writing `claude plugins install code-review@claude-plugins-official` does the same thing.